Noor has 100 test questions for a documentation chatbot and grades the replies by eye every Friday. She wants a verdict that a script can count, plus a reason she can read when an answer fails.

The end-to-end evaluation in the Claude Cookbook guide on retrieval augmented generation (published July 2, 2024) shows a format for this. A judge model, Claude 3.5 Sonnet in the recorded run, compared each Generated Answer with a reference called the Correct Answer. It replied inside `<content>` tags with an `<explanation>` first and the verdict after it:

```
<content>
<explanation>The Generated Answer is correct. ...</explanation>
<is_correct>true</is_correct>
</content>
```

A failing answer received `<is_correct>false</is_correct>`. Noor can tally the verdicts for accuracy and read the explanations for failures. The guide warns that full evaluations take a while and may hit rate limits depending on usage tier.